Which model should handle the next turn? That choice decides how to proceed once a fallback model has answered on a Claude message thread (beta, header `message-threads-2026-08-12`), since the API did not store that answer. Remaining with the fallback model takes a new thread with no `fallbacks` field and with `model` copied from the `fallback_message` entry in `usage.iterations`. Otherwise, put the whole conversation, including that answer and your next message, in a new create request that still sends the server-side fallback beta header, which is what the SDK's thread helper does. Both routes begin with `"thread": {"type": "create"}`.